The Python SDK and the Ruby SDK from Anthropic are both published as `anthropic`, and both have `2.25.0` as their latest version. The registry tells them apart. On PyPI, `anthropic` is the Python client for the Claude API, with sync and async clients and Pydantic models. On RubyGems, `anthropic` is the Ruby client, with Sorbet types and streaming helpers.